**I switched my agent to `multiagent_20261001` this morning, but the session I've had open since yesterday acts the same as before. Does it take a while to propagate?**

Waiting won't help. In Claude Managed Agents (beta), updating the agent's `multiagent` block from `coordinator` to `multiagent_20261001` leaves sessions that already exist untouched. Your session from yesterday was created before the update, so it doesn't pick up the new block or the abilities it enables, such as starting workflow runs or defining subagents. Create a new session with the agent now that the update is saved, and that session will use the new configuration. The order matters when you test a migration: update the agent first, then start the session.